**I maintain sample code in several languages. Could someone give me a cheat sheet for reaching Managed Agents agents in each Anthropic SDK?**

Four spellings cover these seven Anthropic SDK languages, and all of them go through a beta namespace because Claude Managed Agents support in the SDKs is beta:

```text
Python, TypeScript, Ruby   client.beta.agents
Java, Rust                 client.beta().agents()
Go                         client.Beta.Agents
PHP                        $client->beta->agents
```

Watch the punctuation and case when you move between samples. Java and Rust put parentheses after both `beta` and `agents`. Go capitalizes `Beta` and `Agents`. PHP writes the client as `$client` and uses `->` where the others use a dot. Python, TypeScript and Ruby share one identical path.